**Why MCP Events does not settle on one way to deliver**

Events have to reach deployments whose shapes do not overlap, and removing support for any one shape leaves real implementers without an option. That constraint led the Model Context Protocol (MCP) Events proposal, SEP-3415 of 2026-10-05, to break with MCP's habit of a single mechanism per task. The price it names is about triple the specification and SDK surface, along with two places for the resume cursor and two lifecycles for subscriptions. What that price buys is three delivery modes: poll, push and webhook. The proposal notes this may be revisited if real deployments converge on a subset.